An insurance broker would like the AI-written recap of each phone conversation to show up in her client notes. The contractor connecting Zoom Phone to her notes app assumes that the permission for reading call records will be the one to ask for.

The granular scopes reference in the partner-built Zoom plugin for Claude shows a separate scope for this. Although the endpoint Get User AI Call Summary Detail sits in the Zoom Phone Call Logs table, its listed OAuth scopes (permission strings) are:

```
phone:read:ai_call_summary
phone:read:ai_call_summary:admin
phone:read:ai_call_summary:master
```

None of the `call_log` or `list_call_logs` scopes is listed for that endpoint. The contractor adds one of the three `ai_call_summary` forms to the app, choosing among the unsuffixed, `:admin` and `:master` versions.